Each piece of content in a streamed Claude API message, whether a text block or a tool_use block, passes through three stages: it opens, it grows and it closes. The opening is announced by the `content_block_start` event. Growth arrives token by token or chunk by chunk, with every increment delivered in a `content_block_delta` event. Completion of the block is reported by `content_block_stop`, while completion of the whole message has a separate event, `message_stop`.